**`INSPECTOR_TLS_KEY_PATH` and `INSPECTOR_TLS_CERT_PATH`**

`INSPECTOR_TLS_KEY_PATH` names a PEM private key, and `INSPECTOR_TLS_CERT_PATH` names the PEM certificate or chain for that key. Set together, they make the MCP Inspector web backend serve its web UI over `https`. A blank value counts as unset. Setting one without the other, an unreadable file, or a key and certificate that are not a usable pair is a startup error, and the listener does not fall back to `http`.

```bash
INSPECTOR_TLS_KEY_PATH=./key.pem INSPECTOR_TLS_CERT_PATH=./cert.pem mcp-inspector --web
```